# Troubleshooting failed calls to `POST /v1/organizations/spend_limits`

This endpoint is Set Spend Limit, a method in the Claude API's beta organization API. It sets a spend limit, which is a cap on metered spend for one scope (what the cap covers) and one period.

**The response is HTTP 403.** Two errors specific to this method share that status, so the status alone does not tell them apart. Read `error.details.error_code` in the response body. The method-specific values are:

- `sandbox_egress_restricted`
- `spend_limits_admin_api_writes_not_enabled`

The method can also return the Claude API's general HTTP errors, so error handling should not assume that every failure carries one of these two codes.

**The response is HTTP 400.** Compare the scope type with the organization type. Claude Enterprise organizations set `user` limits, while Claude Console organizations set `organization` and `workspace` limits. Every other combination returns 400.

**The caller is a Claude Console organization.** Confirm that it has access. Setting `organization` and `workspace` limits through the API is in an early access preview, and the way to request access is to contact the Anthropic account team. Check the shape of the limit as well: these two kinds are monthly and always carry an amount.

**A header seems to be missing.** Set Spend Limit lists `anthropic-version` (a string, for example `2026-10-21`) and `anthropic-beta` (an array of AnthropicBeta values), and both are optional. A working curl request also sends `Content-Type: application/json` and `Authorization: Bearer $ANTHROPIC_API_KEY`.